Customize > Connectors is one of two places inside Claude for browsing connectors, the links between Claude and tools such as Gmail or Notion. It opens from the left sidebar. The second route starts in the chat window: click the + button in the lower left, then select Connectors. Either path lets a user browse connectors without leaving Claude.